Where data is available, it goes into the sample offer letter for a made-up Senior Product Manager: the job title is filled in, and the salary appears as a range with a note to confirm the exact figure with HR before sending. Three fields stay blank, namely the candidate's full name, the proposed start date and the offer expiration date. The letter also carries an at-will clause and a legal review disclaimer. It is built on `offer-letter-template.md` in the worked example of job-post-builder, a skill in Anthropic's Small Business plugin.